Users of the QuickDesign CLI are not asked to sign in again each time a session expires, because the tool saves a refresh token next to the access token and renews sessions transparently. Both tokens live in `~/.config/quickdesign/auth.json`, a file written with 0600 permissions. That file is the product of a browser handshake, in which the CLI launches the default browser, the QuickDesign web app hands a token back, and the CLI stores it. In `@quickdesign/cli`, a community plugin listed in the deprecated anthropics/claude-plugins-community repository, the command that performs this handshake is:

```bash
quickdesign login
```